All three student worksheets of a tiered science lesson, and not just the Below one, receive a vocabulary glossary and CER (claim, evidence, reasoning) sentence supports when nothing else is specified. The same silent defaults set the tiers to below / at / above, cover the full lesson with every phase and its exit ticket or CER task, and leave out OpenSciEd structure unless use of that curriculum is confirmed. They are set by rule R8 in the science reference of the `k12-lesson-differentiation` skill, in anthropics/k12-teacher-skills.